**Providing single-cell analysis guidance to a Claude organization**

On Claude Team and Enterprise plans, an Organization Owner can add the scVI-Tools skill bundle, a skill for deep learning-based single-cell analysis, at the organization level. The owner first downloads the `scvi-tools` ZIP and confirms that skills and code execution are turned on. Uploading the ZIP is then done with the add button, found at the top of the organization's skills and plugins.